On a whiteboard at a property-management company, three ways to cut the Claude API bill for a tenant maintenance chatbot are sorted by expected savings: a cheaper model, lower effort, then prompt caching. The team plans to work from the top down.

That ranking has a narrower job. It decides which cost levers deserve a change at all and where the evaluation budget gets spent. The order of application is fixed separately: free wins first, then effort and budgets, then model choice. Free wins, such as prompt caching and trimming input and output tokens, lower spend without lowering output quality. The later levers trade intelligence for cost.

So the team caches first, sweeps effort second and considers the model last. One exception exists: a project that has an eval and is hillclimbing against it can explore model and effort combinations early.